# Identity provider connections in the Compliance API activity feed

An identity provider connection links an identity provider to a parent organization for single sign-on. Anthropic's Compliance API reports the life of such a connection through three activity types, all returned by `GET /v1/compliance/activities`. Each one identifies the connection by `idp_connection_id`, a string shaped like "idpc_01Ab...".

**Creation.** An `org_idp_connection_created` activity means a connection was added to the parent organization. Its `display_name` is the name the administrator gave the connection.

**Change.** An `org_idp_connection_updated` activity means one of the connection's settings changed. The `action` field names that setting and takes one of four values: `"renamed"`, `"shown_at_sign_in_changed"`, `"sso_restricted_to_scim_directory_members_changed"` or `"unspecified"`. Here `display_name` is the name after the change, so a rename activity shows the new name.

**Removal.** An `org_idp_connection_deleted` activity means the connection was removed from the parent organization, and the settings that referenced it were removed too. In this activity `display_name` is the name the connection had at the time of deletion. The boolean `directory_removed` tells you whether a directory sync connection was removed along with it. An optional array of strings, `unrouted_domains`, names the verified domains whose single sign-on went through the connection. After the deletion those domains no longer route anywhere.

Because a connection can be renamed, the three activities may show different values of `display_name` for the same connection. A reader who wants the history of one connection should group activities by `idp_connection_id` and treat `display_name` as a label that belongs to a particular moment: creation, the latest change, or deletion.